Clicking through settings screens is a chore for the lone platform engineer at a concert-ticketing startup. She created her AWS KMS key with `aws kms create-key` and wonders whether registering it for the startup's Claude-powered seating helper has to happen in a browser.

On Claude Platform it doesn't. Adding an AWS KMS key as a customer-managed encryption key (CMEK) and attaching it to a workspace can be scripted with the Admin API. The manual route is also available: in the Claude Console, she would add the key under **Encryption keys** on the Data retention page, verify it, then attach it to a workspace. Before automating, she should know that attaching a key can't be undone. The key can't be removed from the workspace or replaced afterward.